The `mock:` prefix marks error messages from the mock server used by the Anthropic TypeScript SDK ecosystem tests. That server, `mock-server.mjs`, runs locally and receives the requests that the test projects send through the SDK. When the SDK has built a request incorrectly, the server answers with a 4xx whose message starts with `mock:`, so the test fails at the call that sent it.